# Upgrade runbook: version-gated `oidc` fields in the Claude apps gateway

Four fields in the `oidc` block of `gateway.yaml` need a minimum version of the Claude apps gateway. Compare your gateway servers against this list before adding any of them.

**v2.1.227: `use_proxy`.** This routes the gateway's own requests to the identity provider (IdP) through the forward proxy set in `HTTPS_PROXY` or `HTTP_PROXY`, respecting `NO_PROXY`. Use `false` to keep them direct.

**v2.1.260: `scope_on_refresh`.** The default is `false`, and refresh-token exchanges then omit `scope`. Turning it on resends the sign-in scope list. Most IdPs return an id_token on every refresh and gain nothing from it. It is for IdPs that return one only when `openid` is requested again, as Okta documents. Absent an id_token, every refresh relies on the userinfo endpoint accepting the refreshed access token.

After enabling it, watch refreshes at `token_endpoint`, and unset the key if they begin to fail. An IdP that granted fewer scopes than requested may answer `invalid_scope`, and adding entries to `scopes` while the option is on can cause that for existing sessions. Where groups gate sign-in or select policies and the refreshed id_token lacks them, pair it with `userinfo_fallback: true`.

**v2.1.284: `client_assertion`.** This block holds `private_key_pem` and `certificate_pem` and accompanies `token_endpoint_auth_method: private_key_jwt` for certificate client authentication. The other methods are `client_secret_basic` and `client_secret_post`.

**v2.1.331: `groups_jsonpath`.** It reads groups from a list of objects in the token, in place of `groups_claim`. Upgrade each replica before adding the key, because an older gateway fails to boot when it is present.